**How do I post a message to a Zoom channel as myself, say from a CI/CD script?**

Use the Zoom Team Chat API, which sends messages as the authenticated user. The `build-zoom-team-chat-app` skill in the partner-built Zoom plugin, part of Anthropic's knowledge-work-plugins repository, shows two steps. You first obtain an access token through OAuth. Then you POST to `https://api.zoom.us/v2/chat/users/me/messages` with that token as a bearer credential and a JSON body holding `message` and `to_channel`, the channel's ID.

```javascript
const accessToken = await getOAuthToken(); // placeholder for your OAuth flow

const response = await fetch('https://api.zoom.us/v2/chat/users/me/messages', {
  method: 'POST',
  headers: {
    'Authorization': `Bearer ${accessToken}`,
    'Content-Type': 'application/json'
  },
  body: JSON.stringify({
    message: 'Hello from CI/CD pipeline!',
    to_channel: 'CHANNEL_ID'
  })
});

const data = await response.json();
// { "id": "msg_abc123", "date_time": "2024-01-15T10:30:00Z" }
```

The skill's sample response carries the new message's `id` and a `date_time`.